JetBrains tests new AI models with large evaluation sets built on private repositories, including its monorepo. CTO Vladislav Tankov explained the reason in an interview Anthropic published on August 13, 2026: some models are tuned to score well on public benchmarks but fall down on actual tasks. He said a private repository makes it a lot easier to check whether a model lives up to its benchmark scores on real work.